The finance lead at a campsite booking company asks what it would cost to keep the company's reservation assistant's processing inside the United States. The assistant runs on Claude in Microsoft Foundry, and the developer only knows how that choice works on the Claude API.

In Foundry, the choice is a deployment type. Deployments hosted on Azure can use US Data Zone Standard, which keeps inference within the United States. It is the counterpart of this Claude API setting:

```
inference_geo: "us"
```

The pricing effect is identical: a 1.1x multiplier. For Claude Sonnet 5.6, the standard $2 input and $10 output per million tokens become $2.20 and $11. The developer can give finance a simple answer: usage on a US Data Zone Standard deployment costs 10 percent more than standard pricing.